For OpenShell's prover to compare an agent's policy with its upper limit, that limit has to be written in shapes the prover can handle. Name binaries and hosts exactly, pair `protocol: rest` with `enforcement: enforce`, and, on any host that offers more than the agent requires, spell out the methods and paths. This is the advice for writing a ceiling, the signed boundary on network access, in the openshell-policy quickstart of the anthropics/claude-quickstarts repository.